**Q: If I hide my tools behind a search step, doesn't Claude still have to know their exact names to look them up? That seems to defeat the purpose.**

Exact names aren't needed. The Claude Cookbook recipe "Tool search with embeddings", written in Python with `claude-sonnet-5-5` as its model, uses semantic search, which matches on meaning. Claude can search with natural language such as "I need to check the weather" or "calculate investment returns".

Claude starts with a single `tool_search` tool whose `query` parameter takes a natural-language description of the kind of tool needed. Your code embeds that description as a vector and ranks the tools by cosine similarity, a measure of how close two vectors are. In the recipe's test, "I need to check the weather" returned `get_weather`, `get_forecast` and `get_air_quality` as the top three, although the query named none of them.